**Cleanup is your application's job**

Until you delete it, a transcript from Claude Managed Agents (beta) stays stored, because a session is a stateful resource. A sensible cleanup routine copies the events worth keeping into your own logs and then removes the sessions that have served their purpose. Don't assume zero data retention (ZDR) takes care of this. Managed Agents is not ZDR-eligible unless it is self-hosted under Legacy ZDR.